Mei maintains an internal dashboard and wants to connect an uploaded document to the Claude coding work in which it was later used. She has been guessing matches from timestamps.

The Compliance API feed provides a shared ID instead. The `ccr_session_file_added` activity records that a user added a file to a Claude Code session. Its `file_id`, like "file_01HX...", is the Files API file that was added, and the `platform_file_uploaded` activity for that file carries the same ID. Mei can read both activity types from `GET /v1/compliance/activities` and join them on the file's ID, which links the upload to a `session_id`.

Some rows will not join. `file_id` is omitted when the file was not uploaded through the Files API. In addition, not every file added to a session produces a `ccr_session_file_added` activity.